Adding more content to a Claude-powered app eventually stops fixing eval failures. After the easy gaps are closed, a growing share of what still fails traces to four other causes: the grader that scores outputs, the harness that runs cases, the way the tuned artifact is organized, and run-to-run variance. Content edits have no effect on those. This is the built-in limit of the analyze -> apply -> run loop used in eval hill-climbing, which treats every failure as the fault of the artifact under edit.